A patent is at risk when a consultant's AI tools help produce the inventive concept, because who counts as the inventor is then unsettled and incorrect inventorship makes a patent unenforceable. On that reasoning, agreements that assign patents in potentially patentable work product are checked for three terms: a representation on AI use, a process for deciding inventorship where AI contributed, and a duty to disclose AI use. Their absence draws a flag advising "Add an AI-use representation and inventorship protocol." The claim and the check both belong to `ip-clause-review`, a skill in Anthropic's claude-for-legal `ip-legal` plugin.